A travel booking service routes requests to different Claude models. One new flow has Claude compare fares from many routes in a single script, and the engineer must decide which models may receive it.

That flow is programmatic tool calling on the Claude API: Claude calls your tools from code in a code execution container, using the code execution tool at `code_execution_20260120` or later. These models support it:

- Fable and Mythos: `claude-fable-5-2`, `claude-mythos-5-2`, `claude-fable-5-1`, `claude-mythos-5-1`, `claude-fable-5`, `claude-mythos-5`, `claude-mythos-preview`
- Opus: `claude-opus-5-6`, `claude-opus-5-5`, `claude-opus-5`, `claude-opus-4-8`, `claude-opus-4-7`, `claude-opus-4-6`, `claude-opus-4-5-20251101`
- Sonnet: `claude-sonnet-5-6`, `claude-sonnet-5-5`, `claude-sonnet-5`, `claude-sonnet-4-6`
- Haiku: `claude-haiku-5-5`

The engineer puts those IDs in the router's list for the fare comparison flow and sends that flow only to them.